**Q: Longer cache lifetime on the Claude API is free, right? I was about to switch everything to 1 hour.**

Writing to the 1-hour prompt cache costs more than writing to the 5-minute cache. List prices in USD per million tokens are:

- **Claude Opus 5.5:** $4 input, $5 for a 5-minute write, $8 for a 1-hour write, $0.20 cache read, $20 output.
- **Claude Sonnet 5.5:** $2 input, $2.50 for a 5-minute write, $4 for a 1-hour write, $0.10 cache read, $10 output.

A 200,000-token write therefore costs $1.60 instead of $1.00 on Claude Opus 5.5, and $0.80 instead of $0.50 on Claude Sonnet 5.5. Cache-read prices differ by model, so use the rate for the model you run.